**When Claude in Cowork can't read a web page**

Priya, a policy researcher, used to give Cowork in Claude Desktop a list of links to summarize and get back a string of failed attempts. She retyped addresses and restarted her router, suspecting her own connection. The real cause was that web fetch, the capability Claude uses to retrieve web pages, wasn't available for her organization.

Claude Desktop v1.44121.1 (2026-09-02) changed how Cowork handles that case. When web fetch isn't available for the organization, Claude says so instead of retrying and reporting failed fetches.

After that change, Priya gets a direct statement in the task. She can tell that the limit applies to her organization and that correcting the links again won't help.